`grant_required` is an HTTP 400 error in the Claude API's beta External Storage endpoints, which handle buckets that an organization registers from its own cloud account. It means Anthropic has not approved External Storage at one of three levels: the organization, the Workspace, or, when the storage is bound to a user profile, that user profile. The remedy is to contact your Anthropic account team. `BetaGrantRequiredErrorDetails` has this shape:

```json
{"error_code": "grant_required"}
```